Respiratory disease surveillance gathered from multiple CDC systems sits alongside wastewater monitoring in one plugin listed in the Claude marketplace. The same plugin also carries Google Health Trends and data on the prevalence of chronic disease. All four kinds of data belong to PopHIVE Public Health Data, which gives access to PopHIVE's datasets from Yale School of Public Health.